**Is swapping the string enough?**

A property manager's automation logs into a tenant-billing program and works through its screens with Claude. The code names its tool as `computer_20251124`. A new maintainer has seen a later identifier and is tempted to paste it over the old one and redeploy.

Both names belong to Computer Use on Claude Platform:

```
from: computer_20251124
to:   computer_toolset_20260801
```

An integration built on the `computer_20251124` tool can move to `computer_toolset_20260801`, and the way to do it is to follow the migration steps Anthropic has documented for that move. The destination is a toolset with its own setup: it has member tools, configs and batch actions, and it uses `toolset_name` on results. Those are the areas of the billing automation to review while working through the steps, together with the API support terms for Computer Use.